In Claude Code agent teams, Claude decides whether to spawn teammates based on the task. Teammates are independent Claude Code instances coordinated by a lead session. If none appear after a user asks for them, one thing to check is whether the task given to Claude was complex enough to warrant a team. The feature is experimental and disabled by default.